**I planned to use one GitHub issuer for everything, including the admin rule that bootstraps our WIF automation. Any downside?**

Yes: your automation loses the ability to update that issuer. In Claude Platform's Workload Identity Federation (WIF), an issuer registers an OIDC identity provider, and rules bind it to service accounts. An OAuth caller of the Admin API cannot update an issuer that backs a rule whose `oauth_scope` is anything other than `workspace:developer` or `workspace:inference`. Rules scoped to `org:admin` or `workspace:manage_tunnels` both trigger this restriction.

Consider registering a dedicated issuer for the bootstrap rule, meaning the rule that lets your workload manage the federation configuration. With that rule on its own issuer, the issuers behind your workspace-scoped rules remain updatable through the API.